**Scoring a legal summary on meaning instead of wording**

A Claude-generated summary of a lease may say the same thing as the reference summary in quite different words. To give credit for shared meaning, a developer can turn each summary into a vector representation (an embedding) and compute how close the two vectors are, with cosine similarity as a common choice. Greater closeness signals that the reference's semantics and context were preserved despite the different phrasing. This evaluation metric for legal summarization prompts is called contextual embedding similarity.